**Requiring the Claude Approvals check in GitHub**

The **Claude Approvals** check, which reports who still has to approve a pull request, becomes required through GitHub's required status checks, which takes admin access to the repository. For the default branch and each other branch that the check should gate, require status checks to pass, add **Claude Approvals**, and select the Claude app that reported it as the source. Do this only in a repository whose default branch has a root policy file, or that a rule in the organization policy matches. Elsewhere, a required check can block merges.